Before his team installs a plugin that writes behavior rules for Claude Code, a platform engineer wants to know which tools its main command may use and what it does first. For the hookify plugin in anthropics/claude-plugins-official, the answer is at the top of the command file `plugins/hookify/commands/hookify.md`, whose frontmatter lists seven tools:

```
allowed-tools: ["Read", "Write", "AskUserQuestion", "Task", "Grep", "TodoWrite", "Skill"]
```

The Skill tool is the one needed at the very start. The `/hookify` command's first instruction to Claude is to load the `hookify:writing-rules` skill with it, so that Claude understands the rule file format and syntax before writing any rule. Task, AskUserQuestion and Write come into use in later steps, for analyzing the conversation, questioning the user and creating the files.